Marcus teaches an evening web development class. He would like his students' coding agents to look up current web practices, but he does not want twenty beginners signing up for a search service and pasting secret keys into their settings.

The Modern Web Guidance skill, from the plugin of the same name in the Claude marketplace, avoids that setup. To find the guides relevant to a task, it uses a search model that works offline and is described as CPU-efficient. No API keys are required. A student who asks about Container Queries, for instance, has the matching guidance located by that offline search model rather than by a keyed outside service. Marcus can leave key management out of his lesson plan for this plugin.